Kenji writes a dashboard for a game studio that lists files stored with the Claude API. His parser breaks in two places: it expects dates as plain numbers, and it tries to print one nested value as if it were text.

The data comes from Get File Metadata, `GET /v1/files/{file_id}`, one of the Claude API's beta files endpoints. The relevant part of its sample 200 response shows the shapes that his parser should handle:

```json
{
  "created_at": "2025-04-15T18:37:24.100435Z",
  "expires_at": "2025-05-15T18:37:24.100435Z",
  "scope": {
    "id": "id",
    "type": "session"
  }
}
```

Both `created_at` and `expires_at` are timestamp strings with six fractional digits and a trailing `Z`. The `scope` field is an object containing an `id` and a `type`, which is `"session"` in this sample. Kenji parses the two dates from strings and reads `scope.id` and `scope.type` separately.